**My `CLAUDE.md` has grown a lot, and I honestly have no idea how big it is in tokens. I've got Python and the `anthropic` package. Where do I start?**

Import the client, create it, and hand the file's text to `client.messages.count_tokens`, the Anthropic Python SDK method for the Claude API's token counting endpoint:

```python
from anthropic import Anthropic

client = Anthropic()
resp = client.messages.count_tokens(
    model="claude-opus-5-6",
    messages=[{"role": "user", "content": open("CLAUDE.md").read()}],
)
print(resp.input_tokens)
```

`open("CLAUDE.md").read()` loads the file, and that text becomes the content of a single `user` message. The call returns an object, and its `input_tokens` attribute holds the token count. This example measures against `claude-opus-5-6`. Because Claude token counts are model-specific, change the ID if your inference requests use another model.